On Monday morning, Beatriz's Claude Desktop wouldn't connect to the Linux server where she had left a long test migration running. Her administrator, Colin, had recently copied a fresh Claude Code binary to the server but had left the other preinstalled program untouched for months.

SSH remote sessions use two programs on the host: Claude Desktop's remote server and Claude Code. With `sshHostProgramsPreinstalled` on, the host needs a version of both that the device's Claude Desktop accepts. A current copy of one doesn't cover the other. Without an accepted version of each, the device can't connect to the host or reach work that already runs on it.

Colin finds the laptop's release in the Claude Desktop release notes, notes its `Bundled Claude Code version` and its `SSH helper version` (the remote server's version), and installs both under `/usr/libexec/claude-desktop-ssh`, beside the old versions.